**Could someone lay out, start to finish, how a Bundler project makes its first Claude API request?**

Begin in a new directory and let Bundler add the `anthropic` gem, which is Anthropic's Ruby SDK:

```bash
mkdir claude-quickstart && cd claude-quickstart
bundle init
bundle add anthropic
```

Next, create `quickstart.rb`. Its first line loads the gem, and `client.messages.create` sends the request:

```ruby
require "anthropic"

client = Anthropic::Client.new

message = client.messages.create(
  model: Anthropic::Model::CLAUDE_OPUS_5_6,
  max_tokens: 1000,
  messages: [{role: "user", content: "How do bees find flowers?"}]
)

message.content.each do |block|
  puts block.text if block.is_a?(Anthropic::Models::TextBlock)
end
```

Each entry in `messages` is a hash with `role` and `content`. Authenticate first, either with `ant auth login` or by setting `ANTHROPIC_API_KEY`, and then launch it with `bundle exec ruby quickstart.rb`.